Cleanup after setup differs by deployment for a Claude Enterprise MCP tunnel. On Docker Compose there's no Secret step to perform. On Helm, if you stored a setup token for the install, delete its Secret first and then ask an Owner to revoke the token, because deletion is not revocation. The `certificates.setupTokenSecret` value stays as it is: future upgrades and syncs succeed with the Secret gone. The Secret in question is `tunnel-setup`:

```bash
kubectl -n mcp-tunnel delete secret tunnel-setup
```